**Worked Example: A Participant Who Cannot Be Reached**

Consider a hypothetical trial whose draft protocol came from clinical-trial-protocol, a Claude Code skill in Anthropic's anthropics/healthcare repository. One participant misses a scheduled visit and sends no word. The steps below apply the skill's rules for loss to follow-up (LTFU).

*Has the participant withdrawn?* No. Withdrawal is active, meaning the participant declines, and this person has said nothing. Loss to follow-up is the passive case, in which contact fails. The LTFU label does not apply yet either, since the skill withholds it until all contact attempts are exhausted.

*What does the site do?* A coordinator phones several times at different times of day, sends certified mail, and checks medical records for recent visits. The skill's list also includes email if the institutional review board (IRB) permits it, text messages if permitted, the emergency contact person per consent, and a query to site staff or coordinators.

*What is the minimum?* The skill requires at least 3 documented attempts via different methods, made over at least 2-4 weeks. For each attempt, the coordinator enters the date, time, method and outcome in the study records.

*What happens when every attempt fails?* The participant is now LTFU. The site notifies the sponsor and reports to the IRB as the IRB's requirements dictate.

*How is the participant analyzed?* This person stays in the intent-to-treat (ITT) analysis. Everything collected up to the last contact is used, and the statistical analysis plan governs the handling of missing data.